Who wrote a brand document affects how far its definition of the brand can be trusted. An unknown author or an individual contributor yields a score of 0.2; a team lead or senior IC, 0.4; marketing leadership, 0.7; and the C-suite or official brand team, 1.0. The higher the author's organizational standing, the more trustworthy the content is taken to be. Tribe AI's Brand Voice plugin names this the authority factor and gives it 20% of the weight in its discover-brand source ranking.